**Q: How does a Zoom meeting bot authenticate with the Meeting SDK, and what goes into the token?**

The Zoom plugin's meeting-bots guide uses two steps. The bot first generates a JWT, issued now and expiring 24 hours later, with payload claims `appKey` (the key) and `tokenExp` (the expiry), signed with HS256 using the secret. It then passes that JWT to `SDKAuth` and waits for the `onAuthenticationReturn` callback.

```cpp
auto iat = chrono::system_clock::now();
auto exp = iat + chrono::hours{24};

m_jwt = jwt::create()
    .set_type("JWT")
    .set_issued_at(iat)
    .set_expires_at(exp)
    .set_payload_claim("appKey", claim(key))
    .set_payload_claim("tokenExp", claim(exp))
    .sign(algorithm::hs256{secret});

AuthContext ctx;
ctx.jwt_token = m_jwt;
m_authService->SDKAuth(ctx);
```